The live text in Yusuf's logistics dashboard freezes for several seconds in the middle of a reply, and his three shipment lookups never overlap in the logs. He had expected them to fire together. His app uses the Anthropic Python SDK's tool runner, `client.beta.messages.tool_runner()`, with `stream=True` and `run_tools_eagerly=True`, the mode that runs tools while the reply streams.

Both symptoms are how that mode works. Calls run one at a time, in the order the model has moved on from them, and reading the stream waits while a call runs. A slow lookup therefore pauses his event loop over the stream. If uninterrupted text matters more for one slow tool, Yusuf can pass its call to `runner.defer_tool_call()` when it appears, which holds the call until his loop body ends.